**There's a chained comparison, `KEEP_TURNS < turn < len(QUESTIONS)`, in the Python example for Claude compaction that keeps recent turns. Can I drop the left half?**

Leave it in. The example for keep-tail compaction (Claude API beta, `compact-2026-09-04`) triggers on this line:

```python
if conversation_tokens > COMPACT_AT_TOKENS and KEEP_TURNS < turn < len(QUESTIONS):
```

`conversation_tokens` is the conversation's size, `COMPACT_AT_TOKENS` the threshold, `turn` the current turn number counted from 1, `KEEP_TURNS` the number of recent turns kept verbatim, and `QUESTIONS` the demo's list of user messages.

The left half requires more turns than the program keeps, so the older part sent for summarization is never empty. With `KEEP_TURNS = 2`, a conversation that crosses the threshold on turn two has nothing older to summarize, and compaction waits until turn three at the earliest.